Writing rules in JSON as well as markdown is one of five ideas named as future enhancements for hookify, a plugin in Anthropic's claude-plugins-official repository whose rules are currently markdown files with YAML frontmatter. The other four are utilities for testing hooks, an interactive builder for patterns, a library of rule templates, and severity levels that would distinguish error, warning and info. The hookify README presents all five as future work.